**How a failed advisor consultation shows up**

When a call to the advisor model does not succeed under the Claude API advisor tool (beta), the response still contains an `advisor_tool_result` block, but it holds a reason code and no advice. Seven values of `error_code` exist: `model_not_found`, `execution_time_exceeded`, `unavailable`, `overloaded`, `too_many_requests`, `prompt_too_long` and `max_uses_exceeded`. A failure is recognized by a `content` type of `advisor_tool_result_error`, which this Python code checks on a Messages `response`:

```python
for block in response.content:
    if block.type == "advisor_tool_result":
        if block.content.type == "advisor_tool_result_error":
            print(block.content.error_code)
```